**Is resending the message history enough to continue a programmatic call?**

With regular conversations I just append messages and call again. For programmatic tool calling in Go (`AllowedCallers` plus `CodeExecutionTool20260120Param`), can I do the same after running my tool?

**Answer:** History alone won't do. In the Anthropic Go SDK, the request that follows a pending programmatic tool call has to carry the container id, and the Claude API rejects the request if it's missing. The id is available as `response.Container.ID`, which is `""` when a response has no container. Pass it through the `OfString` side of the `Container` union:

```go
id := response.Container.ID
next.Container = anthropic.MessageCreateParamsContainerUnion{
    OfString: anthropic.String(id),
}
```

Here `next` is your follow-up `anthropic.MessageNewParams`. Its user message must also hold only `tool_result` blocks.